The **Permissions** tab of a Sign in with Claude (beta) app is where the path to a refresh token begins: switch on **Offline access** there. Next, add `offline_access` to `scope` in Step 1, when you start the authorization. For an app that asks for `openid email`, the field becomes:

```python
"scope": "openid email offline_access",
```

The approval page changes as a result, asking the user to let your app keep this access without another sign-in. A refresh token is what lets the app fetch a new ID token later without returning the user to Claude.